Claude Code v2.1.305 and later retry a request when an `Extra inputs are not permitted` error names `defer_loading` or `tool_reference`. This 400 error means that the receiving endpoint refused a field of the request, and for these two names Claude Code responds by sending the request once more without its tool search fields. If your message mentions either name and you run an older version, update from the shell:

```bash
claude update
```